The alert handler at a freight-tracking company does everything in one pass. It receives a notice from Anthropic, queries two internal databases, opens a ticket, and replies after about twelve seconds. The same notices keep arriving again, as if the first reply never counted.

The cause is the response deadline for organization webhooks, the Claude API beta feature that sends events about your organization to a URL you register. A receiver has 5 seconds to return a `2xx` status, and any code in that range will do. A response outside `2xx`, or no response at all, counts as a failed delivery attempt, and Anthropic retries failed deliveries.

The fix is to reorder the work. The handler verifies the signature, records the event, and returns `2xx` within the 5 seconds. The database queries and the ticket run afterward, for example in a background job.